**Q: We need a single response of around 200k tokens. We got that from Claude Opus 4.8 in batch mode, so can Claude Mythos 5 do the same?**

Plan on 128K tokens, which is the max output for Claude Mythos 5 on the synchronous Messages API. What you used on Opus 4.8 is a beta capability of the Message Batches API: with the `output-300k-2026-03-24` beta header, certain models can return up to 300k output tokens. Those models are Claude Opus 5.5, Claude Opus 5, Claude Sonnet 5.5, Claude Sonnet 5, Claude Haiku 5.5, Claude Opus 4.8, Claude Opus 4.7, Claude Opus 4.6 and Claude Sonnet 4.6. Claude Mythos 5 doesn't appear in that list, so a 200k-token single response calls for one of the listed models, in a batch, with the header.